**Worked example: sorting the 18 tools of the Backstory plugin**

The Claude marketplace listing for the Backstory plugin gives its 18 tools in one alphabetical list, from `account_company_news` to `top_records`. Sorting them by the noun in each name yields four groups, and the group sizes can be checked against the total.

**Step 1: collect the names that contain "account."** There are five: `account_company_news`, `ask_sales_ai_about_account`, `find_account`, `get_account_status`, and `get_recent_account_activity`. Thirteen tools remain.

**Step 2: collect the names that contain "opportunity."** This group also has five members: `ask_sales_ai_about_opportunity`, `get_opportunity_engaged_people`, `get_opportunity_scorecard`, `get_opportunity_status`, and `get_recent_opportunity_activity`. Eight tools remain.

**Step 3: collect the names that contain "record."** Four qualify: `fetch_records`, `find_record_by_crm_id`, `preview_records`, and `top_records`. Only `find_record_by_crm_id` uses the singular form. Four tools remain.

**Step 4: list what is left.** The last four names contain none of the three nouns: `backstory_home`, `get_engaged_people`, `get_scorecard`, and `situation_search`.

**Check the total.** Five account tools, five opportunity tools, four record tools, and four others add up to 18, which matches the Backstory list.

Two names in the last group are easy to confuse with names from step 2. `get_engaged_people` is a separate entry from `get_opportunity_engaged_people`, and `get_scorecard` is a separate entry from `get_opportunity_scorecard`. All four appear in the listing.